**The kept version ID in a Plugins API release pipeline**

The ID of a new build's version is what lets a later pipeline run recheck a blocked content scan. That run skips the upload and starts at the step **Check the new version's scan** with the ID you kept. Any upload you do make goes in as the next build, and later builds can still be uploaded. Once you promote a later build, stop checking the blocked one.